Nine minutes is the most that load spreading can shift a run of a Claude Managed Agents scheduled deployment (beta), so a daily or weekly schedule reaches that cap rather than the full 15 percent of its interval. The general rule is up to 15 percent of the gap between runs, bounded by a 5-second minimum and the 9-minute maximum. The timestamps in `schedule.upcoming_runs_at` leave this shift out and show the configured schedule exactly. The shift is called jitter.